**Why a faster Claude reply can be a less accurate one**

Before a Claude 5.5 model answers, and again between the tools it calls, it can write out reasoning about the problem. That written reasoning takes time to generate, but it accounts for a large share of what makes the model capable. The Claude API calls it thinking and controls it through the `thinking` request parameter. A developer chasing lower latency should switch it off only in cases where getting a response quickly counts for more than getting it right.